While tidying an inherited invoicing service, Annika finds that its Claude API requests send a header value, `skills-2025-10-02`. She is unsure whether removing it is safe, whether keeping it is harmful, and whether her new endpoint needs it too.

The value is the beta header for Skills, which are uploaded folders of instructions, scripts and resources built around a `SKILL.md` file. Skills are generally available on the Claude API, so the header is no longer required. Her new endpoint can use the standard `client.messages.create` call in the Anthropic Python SDK with no beta header at all. The older requests can stay as they are, because requests that still send `skills-2025-10-02` continue to work unchanged. What every Skill request does need is the Skill listed in `container.skills` and the code execution tool turned on.